`usage.fallback_credit.status.reason` is the response field to log when using best-effort retries with fallback credit, the Claude Platform beta that discounts retrying a refused request on another model. A best-effort retry still succeeds when its credit token fails, but it is billed at the normal price. The value of this field is how you find the cause of the failure.

```
usage.fallback_credit.status.reason
```